A support engineer compares reports from three Linux developers whose sandboxed Claude Code sessions were killed. One sees a warning about files "left behind," one sees a warning about "stale" files, and the third sees nothing from `claude doctor`.

The Claude Code version explains the difference. The files are sandbox mask files, 0-byte read-only placeholders at paths the sandbox denies writes to. The warning about them appears on Linux and WSL2 when sandboxing is enabled with filesystem isolation on.

- From v2.1.309, it reads `Sandbox mask files left behind at write-deny paths`.
- Before v2.1.309, it read `Stale sandbox mask files left by a killed session`.
- Before v2.1.257, `claude doctor` didn't flag these files.

The third developer's clean report therefore doesn't rule the files out, because versions before v2.1.257 leave the same placeholders behind when a session is killed.